# Worked example: letting a second organization's accounts into Claude Desktop

Priya administers a company that manages Claude Desktop through the Enterprise Admin Console. The **Block other accounts after a member signs in** switch is on, so once employees have used the app signed in to the company's organization, it rejects personal accounts and accounts from other organizations on that computer login. Some employees now also need accounts in a sister company's Claude organization.

Her choices are to allow one organization or to remove the block, either on every device or on a single one. She wants other accounts to stay out, so she allows the sister organization.

1. She opens **Organization settings > Desktop 3P > Connection** and finds **Desktop sign-in**, where the unblocking controls are.
2. She clicks **Edit list** in the **Allowed organizations** row.
3. Below her own organization's ID, she enters the sister organization's ID on a separate line.
4. She clicks **Save**.

Had the block been off, the right order would have been to save this list and only then turn on the switch.

The edit allows more accounts, so Claude Desktop applies it with no restart once a device receives it. Marco, who is signed in to Priya's organization, needs access today. She tells him to quit the app and open it again to get the change sooner. His first attempt is to close the window, which isn't enough, so he quits fully and reopens.

A colleague's laptop runs a version earlier than Claude Desktop 6.28899.2. There, standard Claude Desktop applies the change only when it next starts, so Priya warns that two rounds of quitting and opening might be necessary.